The review-reputation skill in Anthropic's Small Business plugin requires that every win-back, a message to a customer who has stopped buying, be drafted for approval and sent one at a time. The business owner approves both the message and the offer inside it. The skill's stated reason is that an offer going out before the owner has agreed to honor it "turns a churn problem into a refund problem."